**Working out what started a deployment run**

Given a single record from `GET /v1/deployment_runs`, the Claude API's beta Managed Agents listing, a client can tell a cron-fired run from a hand-started one. A run begun by creating a session directly against the deployment is marked `"manual"`. One fired by the schedule is marked `"schedule"` and also includes the date-time field `scheduled_at`. The marker is the `type` value inside the run's `trigger_context` object, shown here for the manual case:

```json
"trigger_context": {
  "type": "manual"
}
```